**Reviewed actions don't run because the result is unreadable**

When a Claude Desktop session on an LLM gateway fails to read `safeguard_results`, the response field holding the provider's decisions on Auto mode actions, any action that requires a review stays unexecuted. Take two steps in order. First, provided Claude Code's built-in safety check is still running, temporarily switch off **Server-side Auto mode checks**. Second, hold the gateway's response to the client against the list of parts it must pass through. The diagnostic report labels this case with a `no_verdict` line and the reason `server_unrecognized_result`.